**Q: I put my bastion's user name directly in the `ProxyJump` line of my SSH config. Claude Desktop now shows "This computer's ssh refuses the jump host's user name". Where should the name go?**

Give it a `User` line in the jump host's own `Host` block. This card appears on macOS or Linux devices, and the last line under **View details** says `the name is the jump host's`. It is the jump host variant of the error in which Claude Desktop can't pass a user name such as `DOMAIN\user` to the OpenSSH client.

Edit your `~/.ssh/config` like this:

```text
Host bastion
  HostName bastion.corp.example.com
  User DOMAIN\user

Host build01
  ProxyJump bastion
```

`ProxyJump` no longer carries the name, and the jump host's block supplies it.